A network-monitoring vendor has a research group and a product group, each with its own Anthropic organization. The research organization is applying for an Anthropic program. The product organization creates the company's user profiles. An engineer holding one AWS account ID is unsure under which name to attach it.

In the Verification Portal, the organization to link a cloud account from follows from the reason for linking:

- **For a program:** the organization that has the program or is applying for it. Here, research.
- **To send user profile IDs:** the organization that creates the user profiles. Here, product.
- **For both, from two organizations:** ask the Anthropic account team which to use.

If this AWS account must serve both purposes, the engineer is in the third case and asks before linking. Guessing is costly, because the vendor can't move the account to another organization itself.